**`session_thread_id` on tool confirmations and custom tool results (Amazon Bedrock)**

On `user.tool_confirmation` and `user.custom_tool_result` events in a Managed Agents session on Amazon Bedrock (beta), `session_thread_id` is an optional string set by the server. It names the subagent thread that the event was routed to, and its value begins with `sthr_`. The server omits the field when it routed the event to the primary thread.